A one-way door and a two-way door are the images used to explain why doubt should be raised before a cease-and-desist letter goes out. Sending the letter on an assumption is the one-way door, and surfacing the doubt is the two-way door. The comparison justifies an instruction to Claude to flag uncertain questions for attorney review and note the uncertainty. It is made by the `/ip-legal:cease-desist` skill, in the ip-legal plugin of Anthropic's claude-for-legal repository.